Brand Voice Enforcement, one feature of Tribe AI's Brand Voice plugin for Claude Cowork, follows a principle that the README states as "Voice stays constant while tone flexes by context." Three qualities belong to the flexible side: formality, energy and technical depth. The plugin adapts them automatically depending on whether the piece is a cold email, an enterprise proposal or a LinkedIn post.